Two people at a marketing agency have different needs. Lena only wants Claude to see her calendar. Omar is onboarding five new hires and wants each to have the agency's brief format, its reporting checklist, and access to the shared files without setting up three things separately.

Lena doesn't need a package. An MCP connector, which gives Claude access to a tool or data source, can be added on its own. The same holds for a skill, which teaches Claude to do a task a particular way.

Omar's case calls for a plugin, an installable package that can hold skills and connectors together. A plugin is the choice when several pieces should be installed and shared as one unit, such as everything for one tool or a team's standard setup. Both start from **Customize** in the sidebar of claude.ai or the Claude desktop app.